A backend developer has started using a coding agent at work and is curious how it came to exist. She would like to hear the story from the people who built it, and she can't commit to watching anything at a fixed time.

Anthropic's webinar "Claude Code Live: Origin story, live demos, & best practices" fits both needs. It is available on demand, and it is a technical session in which the creators of Claude Code give a behind-the-scenes look at the product. They talk about its development journey and the challenges they overcame. The featured speakers are Cat Wu, Head of Product, Claude Code; Boris Cherny, Head of Claude Code; and Cal Rueb, Member of Technical Staff, all at Anthropic. The webinar is listed at claude.com/resources/webinars/claude-code-live.